An agritech startup connects Claude to its irrigation-sensor servers through an MCP tunnel in Claude Enterprise. The installation credential passed through a TLS-intercepting forward proxy, so the developer had it cancelled right away and marked the cleanup finished.

One step remains. The credential is a setup token, and its holder can add a certificate authority (CA) to the tunnel. Revoking the token doesn't remove a CA that it already added. So, once for each token, the developer prints the CA fingerprint of each install of the tunnel and asks the Owner to compare those fingerprints with **Certificates** on the tunnel's page.

The developer shouldn't look for the forward proxy's own CA in that list, because it isn't expected there. A listed CA that nobody can account for needs follow-up with an Owner through the procedure for revoking an unused certificate.